After a coding agent tidies the grading code in a Python eval runner for a Claude-powered knitting-pattern converter, the next run refuses to start. The agent could rewrite the stored hash and carry on, and it must not.

The runner was written in Python for the Claude API skill's `/claude-api build-eval` workflow because the machine has neither `node` nor `bun`. Such a runner still carries a harness-integrity gate: a sha computed over the runner file plus the files in `_state.json.harness_paths`. On a mismatch, it refuses to run until the harness is re-approved.

Re-approval is the user's to give and never the AI agent's, exactly as with `--approve-harness` on the JavaScript `runner-scaffold.mjs`. The agent's job here is to report the edit and wait for the developer to approve it.